Sticky notes line the monitor of a developer who runs the guest-services chat for a ski resort. Each note names one Claude model and her guess at when it might be switched off, and she wants real commitments before planning next winter's release.

Claude Platform collects them on a single page, "Model deprecations", at https://platform.claude.com/docs/en/about-claude/model-deprecations. It gives the lifecycle status and retirement commitment of every Claude model, so one visit covers all her notes, legacy models included.

Her chat runs on Claude Fable 5.1 (`claude-fable-5-1`), released September 1, 2026. Its status is Active (legacy): it is still available, while Claude Fable 5.2 is the current Fable model, and migrating to it is worth considering. Retirement of Claude Fable 5.1 comes not sooner than September 1, 2027, which is the earliest possible date rather than a scheduled one.